When an organization's endpoint detection and response (EDR) vendor is absent from the vendors approved for the Claude Cowork virtual machine, Claude Desktop won't install its sensor package. The organization has two steps to take: ask the vendor to apply, and tell its Anthropic account team, if it has one, that this vendor is needed. Vendors apply through Anthropic's form for EDR vendors to join the Cowork EDR integration, which Team and Enterprise plans can use in beta.